If one Docker Compose host is all that runs a Claude Enterprise MCP tunnel and it must go on serving during an upgrade, the regular way of applying the change isn't the one to pick. The procedure for that situation is to apply the change with no gap. Kubernetes installs have a different concern at the same step: they deploy with the new release's chart version and digest, and keep a record of both values for future changes.